**Printing the instructions Claude has in a channel**

The instructions that apply in a Slack channel may have been written at the workspace level or in the organization's Slack defaults. Seeing them through the Claude Tag API (beta, limited to Claude Enterprise organizations) takes a channel read that includes inherited values, as in this Python example:

```python
channel = client.beta.organization.claude_tag.slack_channels.retrieve(
    "slch_011CZkZmRt4vNq8sHbYw2KdX",
    include_inherited=True,
)
print(channel.settings.instructions)
```

Here `client` is `anthropic.Anthropic()`. The flag to set to `true` is `include_inherited`. C# and Go developers write `IncludeInherited`, and Java and PHP developers write `includeInherited`.